Kenji gave his Claude Code runners a proxy address, but he wants the network itself to enforce it. An outdated `claude` binary or a wrapper script that drops environment variables could let sessions connect directly with no error.

With the self-hosted Agent Proxy (public beta), the answer is the runner egress rule, the outbound network rule applied to self-hosted runners. It permits the runner's user to send traffic only to the proxy's address on its port, such as `8443` in `https://<proxy-host>:8443`. DNS isn't allowed. As a result, calls to the Anthropic API travel through the proxy as well.

With DNS unavailable, Kenji gives each runner a hosts entry for the proxy's host. Under this rule he also leaves `HTTPS_PROXY` unset on the runners.